The prune, compaction, and context editing are the context lifecycle levers that Anthropic compared on the long variant of its triage job on Claude Sonnet 5. The baseline had prompt caching and input trimming (image resizing and tool search) on and cost $1.09 USD a run. Each lever was added separately to that baseline. The prune cost 39% less, and compaction cost 32% less. Context editing cost 4% more, a difference inside the 10% band that the comparison counts as no change.